`org_user_invite_accepted` is the activity type that the Claude Compliance API's GET `/v1/compliance/activities` endpoint returns for an accepted organization user invite, as an `OrgUserInviteAccepted` object. Its `invite_id` field gives the tagged ID of the invite that was accepted. Its `rbac_group_ids` field lists the IDs of the RBAC (role-based access control) groups that the user was added to on acceptance, as confirmed by the group service. `rbac_group_ids` is absent in two cases: on rows written before this information was recorded, and when the invite carried no groups.